**Is `latest` an Anthropic-only shortcut, or does it work on my uploaded Skill?**

It works on both. In a `container.skills` entry on the Claude Messages API, `"version": "latest"` is accepted for Anthropic's pre-built Agent Skills and for custom Agent Skills alike. The formats diverge only when you pin. Anthropic Skills are versioned by date, for example `20251013`. Custom Skills are versioned by ID, for example `skver_01AbCdEfGhIjKlMnOpQrStUv`.

```python
{"type": "custom", "skill_id": "skill_01AbCdEfGhIjKlMnOpQrStUv", "version": "latest"}
{"type": "custom", "skill_id": "skill_01AbCdEfGhIjKlMnOpQrStUv",
 "version": "skver_01AbCdEfGhIjKlMnOpQrStUv"}
```

The first line uses `latest`, and the second fixes the request to one specific version of the uploaded Skill.